**Newbie question: does "auto-renewal with 60-day notice" mean I get 60 days after the renewal to back out? And what's a 30-day data deletion clause?**

It runs the other way. In the translation table of the stakeholder-summary skill, from the commercial-legal plugin in Anthropic's claude-for-legal repository, "Auto-renewal with 60-day notice" becomes: "This renews automatically every year. To cancel, we have to tell them two months before the renewal date." Notice has to reach the vendor ahead of renewal.

The same table renders "Data deletion within 30 days of termination" as: "When we cancel, they delete our data within a month. Export anything you need before then." Any data you want to keep should be pulled out before the vendor removes it.